A real-estate listing tool written in C# uploads property brochures to Claude. The developer first handed over a raw stream, which compiled, but there was nowhere to say what the brochure is called or that it is a PDF.

The raw stream compiled because of how the Anthropic C# SDK models uploads to the Claude Files API. The `File` property of `FileUploadParams` takes a `BinaryContent`, the SDK's wrapper for file data, and `BinaryContent` converts implicitly from both `Stream` and `byte[]`. To set the file name and content type, the developer constructs the `BinaryContent` explicitly with `Stream`, `FileName` and `ContentType`:

```csharp
FileMetadata meta = await client.Files.Upload(new FileUploadParams
{
    File = new BinaryContent
    {
        Stream = File.OpenRead("doc.pdf"),
        FileName = "doc.pdf",
        ContentType = new("application/pdf"),
    },
});
```

Calling `client.Files` this way takes no beta header and needs SDK 12.41.0 or later.